**How `build-connector` connects a tool**

`build-connector` is the skill in Anthropic's small-business plugin that Claude offers when an owner wants to use a tool that isn't connected or listed. As the plugin's business-pulse skill describes it, `build-connector` checks the connector directory first. Otherwise it makes the connection through Zapier. It never hand-builds against a raw API.